**Q: Our team has run device protocols through Anthropic's clinical-trial-protocol skill, and now we have a biologic. The intake questions are identical for drugs, aren't they?**

Not quite. Both paths in Step 2 of the Clinical Trial Initialization Skill (anthropics/healthcare) collect five items, but the drug list is its own. Claude is told to ask for the drug name, which is the official or working name of the pharmaceutical or biologic. Next comes a drug description of 2-3 sentences covering mechanism of action, formulation and route of administration. Where devices have "Intended Use", drugs have "Indication", the condition or disease to be treated. The target population covers age, disease stage, prior treatments and similar details. Special considerations for a drug are known safety concerns, prior clinical data and mechanism insights.